# Review comments on a draft help-desk article about Claude for M365 storage

**Draft:** "Everything the add-in saves belongs to the signed-in user."
**Comment:** Too broad. Conversations, memory notes, and the Outlook writing style guide are per user. Uploaded skills, most connector registrations, crash-detection records, and conversation parts left by earlier versions belong to the storage location, so whoever reaches that store shares them. Add that this matters only when people share one operating system account, and that the fix is an account for each person.

**Draft:** "`claude-local-skills` holds only uploaded skills."
**Comment:** This database also holds templates bundled with those skills, and skills Claude drafted that the user saved locally. Its scope is the device profile.

**Draft:** "Connector tokens are always tied to the user's account."
**Comment:** `claude-mcp-gateways` scopes client registrations and access and refresh tokens to the connector's address. Only an entry made while signed in to an organization that manages the add-in from the Enterprise Admin Console also holds organization and account IDs; the add-in uses such an entry only while that account is signed in to that organization.

**Draft:** "Crash records always name the tool."
**Comment:** A record in `claude-office-inflight`, one per pane running a tool call, holds a fixed label instead of the name for a connector's tool or a tool the add-in does not have. Mention that it can hold the document's path or URL in Excel, Word, and PowerPoint.

**Draft:** "Local storage is just settings."
**Comment:** It is scoped to the browser profile and also keeps onboarding and terms flags, the active sign-in profile, a per-installation identifier, and a one-way hash of the Entra ID object ID; chat history can be keyed to either identifier. With sensitivity label checks on, it adds linked tenant IDs, blocked label IDs, and the last check time.